**Noticed the Python SDK puts memory stores under `client.beta`. Is that a leftover, or is the feature really still beta for, say, `claude-sonnet-5-6` on the Claude API?**

It really is beta. Memory stores, which give an agent memory that survives across sessions, are offered through the Claude Managed Agents API and are in beta on every model, `claude-sonnet-5-6` included. The status is the same on each supporting platform: the Claude API, Amazon Bedrock, Claude Platform on AWS, and Claude Models on Google Cloud (Anthropic managed).

In Python, the calls look like this:

```python
for memory_store in client.beta.memory_stores.list(include_archived=True):
    print(memory_store.id, memory_store.name, memory_store.archived_at)
```

Memory store requests need a beta header: `managed-agents-2026-04-01` on Amazon Bedrock and `agent-memory-2026-07-22` on the other three platforms.